**Academy Enrollment (Claude API term)**

An Academy Enrollment, in the Claude API's organization endpoints, shows one organization member's progress in one Claude Academy course. Its scope is a single pairing of a person and a course, and progress in that course is what it reports. The enrollments of an organization's members are listed by the List Academy Enrollments endpoint, `GET /v1/organizations/academy/enrollments`.